**Q: What state is a Claude Managed Agents session left in after a refusal? I'm drawing a state diagram for our orchestrator and don't know where that arrow points.**

Point the arrow at idle. In Claude Managed Agents, a refusal ends the current turn, and the session then goes idle. The event that tells your orchestrator about it is `session.status_idle`, so the refusal branch of your diagram starts from that event. An idle event doesn't always mean a refusal, so label the branch with its condition: the turn was refused when `stop_reason.type` or `stop_details.type` is `refusal`, and either field can be the only sign. Add one note if your agent uses async tools: later idle events can repeat a refusal that an earlier one already reported.